**Where does the Anthropic C# SDK keep its MCP helpers?**

*I've used the core Anthropic package in C# for a while and now want to work with MCP. Does Anthropic provide anything for that in .NET?*

Yes. `Anthropic.Mcp` is the package of the Anthropic C# SDK that provides helpers for MCP, the Model Context Protocol open standard. It sits in the anthropics/anthropic-sdk-csharp workspace as its own package, next to `Anthropic`, the core SDK that you already use.

Its role differs from that of the other packages with a suffix. `Anthropic.Bedrock`, `Anthropic.Foundry`, `Anthropic.Vertex`, `Anthropic.Aws` and `Anthropic.GoogleCloud` are provider packages, whereas `Anthropic.Mcp` is a package of MCP helpers. Release notes and version history for the helpers are in the `Anthropic.Mcp` changelog.